`temperature` is validated differently depending on the Claude API version. On version `2023-06-01` it must fall between 0.0 and 1.0, and an invalid value returns a 400. Some models, such as Claude Opus 5.5, have the parameter removed and reject it with a 400 regardless. On version `2026-10-21`, any `temperature` returns a 400 on every model, and so does any `top_p` or `top_k`.